Context window and max output are identical across Claude Fable 5, Claude Fable 5.2, Claude Opus 5.6, Claude Sonnet 5.6 and Claude Haiku 5.5. Each has a context window of 1M tokens, and each has a max output of 128K tokens. The 128K number carries a condition: it is the limit for the synchronous Messages API. These five models differ in other respects, such as price, default effort and knowledge cutoff.